`StatusCode` 429 on an `*anthropic.Error` tells Claude API Go SDK code to back off and retry the request. The status corresponds to `rate_limit_error`, whose causes are too many requests or a monthly spend cap. The spend-cap kind is the exception: it is not retryable.

```go
var apierr *anthropic.Error
if errors.As(err, &apierr) && apierr.StatusCode == 429 {
    // back off and retry
}
```